**The Managed Agents vault takes secrets in but never hands them out**

A vault in Claude Managed Agents holds credentials that Anthropic manages on your behalf, and a session gains them when you list the vault in `vault_ids` at creation:

```json
{
  "agent": "agent_abc123",
  "environment_id": "env_abc123",
  "vault_ids": ["vlt_abc123"]
}
```

Five fields carry the secrets you supply: `secret_value`, `token`, `access_token`, `refresh_token` and `client_secret`. All five are write-only. You can send them to the API, but no API response contains them.